`required` declares a field in a structured output schema for the Claude Ruby SDK. It is used inside a subclass of `Anthropic::BaseModel` and takes the field's name as a symbol, followed by its type. A string field uses `String`, and a boolean field uses `Anthropic::Boolean`. Structured outputs make Claude's response follow the schema that the class describes.

```ruby
class ContactInfo < Anthropic::BaseModel
  required :email, String
  required :demo_requested, Anthropic::Boolean
end
```